**I'm used to thinking of API calls as stateless. Does a Claude Managed Agents session keep anything, and what happens on the stream when I delete one?**

It does keep state. Sessions in Claude Managed Agents (beta) are stateful resources, and their transcripts persist until you delete them. The feature is not eligible for zero data retention (ZDR), with one exception: self-hosted Managed Agents under Legacy ZDR.

Deleting a session produces the `session.deleted` event. That event ends any active event stream, and the session emits no further events after it. A client that is listening should treat `session.deleted` as the last thing it will receive from that session.